Workspace permissions and organization permissions are separate in Claude Models on Google Cloud (Anthropic managed). An organization-level route doesn't target one workspace; its effect is on the whole Anthropic organization. Among the three predefined Google Cloud IAM roles, the one that adds the permissions checked on the organization, while keeping everything in `roles/claude.user`, is `roles/claude.admin`. Its display name is Claude Admin, and you assign it on the project.